Before TRES Finance balances can be checked against DeBank in Claude Code, three things must be in place: at least one EVM wallet with a `0x...` address tracked in TRES, a DeBank API key, and TRES access authenticated through `get_viewer`. The check opens with a `get_viewer` call that confirms the organization name. These requirements come from `tres-asset-balance-validation`, a skill in the TRES Finance plugin, which points to cloud.debank.com for a free key.